An operations director keeps seeing the same gap: inspectors prove that a vendor shipped bad gaskets, and the buyers two floors up never start looking for another vendor. He wants to know whether any tool is aimed at that gap.

The `supplier-escape-to-alternate-source` skill in the Claude for Manufacturing plugin is aimed at it, and calls itself "The plugin's cross-area proof point." The skill's claim is that a quality finding automatically starting a sourcing action essentially never happens today. Its explanation is that quality and purchasing live in different systems and different departments. By the skill's own account, that handoff is the whole point of the chain. It makes the handoff by linking `ncr-writeup` and `root-cause-capa` on the quality side to `supplier-quote-request`, which builds the request for quotation for an alternate source once a person owns the supplier-caused determination.